**Do I pass `page=2` to get the second page of RBAC Groups?**

*I've used plenty of REST APIs where you just count up page numbers. I assume the Claude API's group listing works the same way?*

It doesn't use page numbers. On List RBAC Groups (`GET /v1/organizations/rbac_groups`, a beta endpoint for Claude Enterprise organizations only), `page` is an optional string. Its value is the `next_page` token that the previous response returned. Make the first request without `page`, copy `next_page` from the result, and send that token to get the following page:

```bash
curl "https://api.anthropic.com/v1/organizations/rbac_groups?page=eyJjdXJzb3IiOiAicmJhY19ncm91cF8wMSJ9" \
    -H 'anthropic-version: 2026-10-21' \
    -H "Authorization: Bearer $ANTHROPIC_API_KEY"
```

The token shown is a sample value, so replace it with the one from your own response.